Personal Finance, the Claude beta offered on Pro, Max and Ultra plans in the US, unlinks your banks automatically in two situations. The first is a move to a Team or Enterprise organization, where the feature isn't available: Claude unlinks the banks when you start the move. The second is deleting your Claude account. In that case the unlinking takes place after the deletion has been processed.